# Study plan: reading Anthropic's computer use demo before writing your own integration

Developers who intend to handle Claude's computer use calls themselves can learn from a complete working example, the reference implementation at https://github.com/anthropics/claude-quickstarts/tree/main/computer-use-demo. This plan takes four sittings.

**Sitting one: watch it run.** The project includes a web interface for its container, loop and tools. Choose a model that supports `computer_toolset_20260801`, then find **Tool Versions** in the sidebar and select that toolset. Some models, such as Claude Opus 5.5 on the Claude API, accept only this toolset and return a 400 error for earlier versions.

**Sitting two: read `computer_use_demo/tools`.** A virtual display, a desktop, applications and an agent loop do not make a full environment without tool implementations. They are the integration code that takes an abstract request from Claude, "take screenshot" or "move mouse" for instance, and performs the matching operation in the virtual environment.

**Sitting three: read `computer_use_demo/loop.py` and `Dockerfile`.** The first is the agent loop that calls the Claude API and runs the tools. The second defines the containerized environment.

**Sitting four: list the tools your application will declare.** Claude typically uses the bash and text editor tools alongside computer use, as in this Python `tools` argument:

```python
tools=[
    {"type": "computer_toolset_20260801"},
    {"type": "text_editor_20250728", "name": "str_replace_based_edit_tool"},
    {"type": "bash_20250124", "name": "bash"},
]
```

With an array like this, dispatch the bash and text editor `tool_use` blocks in the same pass as the computer calls. Anthropic's simplified Python `sampling_loop` example assumes the toolset is declared alone. Its helper answers computer use member calls and nothing else, and it regards a turn with no answered calls as a completed task.